A root cause for a single on-call alert, three threads working in parallel, an agent that recognises patterns and follows team conventions, and a download button for a postmortem PDF: these are the four results a participant sees, in order. They come from adding one agent with a runbook skill and custom tools, then an incident commander with an investigator per page, then memory stores holding team history and the agent's notebook, and finally file output. Together they form the four parts of Anthropic's Ship Your First Managed Agent workshop.